**Replacing print-statement timers around tool calls**

Dele's warehouse assistant answers stock questions by calling his lookup functions. He wrote his own loop with print statements and stopwatches, and he still can't tell how many times a slow question went back and forth with Claude.

The tool runner in the Claude Python SDK fits. `client.beta.messages.tool_runner()` loops between Claude and his tools until Claude stops asking for one. With OpenTelemetry tracing on, the loop, every request and every tool execution each get a span, meaning one timed step in a trace tree. A one-tool question on `claude-sonnet-5-5` produced:

```
anthropic.messages.tool_runner  [INTERNAL  OK  1.94s]
    anthropic.messages.create  [CLIENT  OK  1.31s]
    anthropic.custom_tool_use get_weather  [INTERNAL  OK  0.00s]
    anthropic.messages.create  [CLIENT  OK  0.59s]
```

Counting the `anthropic.messages.create` spans gives the number of requests the question took, and the durations show where the time went. SDK tracing is in beta, so these names can change between versions.